**Which error a workflow run reports for each limit**

Limits on workflow runs in the Claude Managed Agents beta map to different error types in the run's final `result`. A workflow, the program an agent writes to run other agents, that starts more agents than allowed ends with `thread_limit_error`. A run that lasts until its lifetime limit, which the agent can set, ends with `timeout_error`. Exceeding any other server limit on workflows produces `unknown_error`, the type also used when the server is unable to continue the run.